**Reading what a Managed Agents thread has consumed**

Every quantity that a Managed Agents session thread's cost is priced on is gathered in one object in the Claude API's beta sessions endpoints. Token totals are `input_tokens`, `output_tokens` and `cache_read_input_tokens`, with `cache_creation` split by cache TTL. Running time is `active_seconds`, the same number as `stats.active_seconds`. `list_cost` may also appear, and `server_tool_use` shows up only once server-tool tracking is available for that thread. The object is `usage`, and it stays null before the thread first goes idle.